Group A, Group B and Group C are the labels that Anthropic's `k12-lesson-plan-creation` skill puts on student materials when a teacher asks for leveled or tiered versions. Group A is below grade level, Group B is at grade level, and Group C is above grade level. Wording about levels stays in the teacher-facing documents of the lesson package described by `lesson.json`.